Anthropic's `pptx` skill, in the anthropics/skills GitHub repository, reminds Claude that text boxes in a PowerPoint slide have padding. This matters when a line or shape is meant to align with the edge of the text. The skill gives two fixes: offset the shape to account for the padding, or set this on the text box:

```
margin: 0
```